Lukas runs a nightly C# batch job that tags thousands of product photos with Claude through Amazon Bedrock. His monitoring dashboard fills with an entry for every model call, and for this one job he wants the library to stay quiet.

Those entries come from the native OpenTelemetry tracing that the Anthropic C# SDK's Anthropic.Bedrock package added in version 0.14.0 (2026-10-14). His tracer provider receives the SDK's spans because it includes the `com.anthropic.sdk.csharp*` source. There are two ways to disable the tracing. In code, he can initialize the client with this setting:

```csharp
OpenTelemetry = false
```

Alternatively, he can leave the code alone and set this variable for the job:

```
ANTHROPIC_OPEN_TELEMETRY=false
```

Either one turns the tracing off. Lukas chooses the variable, since it needs no rebuild of the batch job.